The self-reflection part of the builder brief exercise in Claude Academy's "AI Fluency for builders" course includes a sentence to complete: "If AI could handle ___, I could spend more time on ___, which is where the most important decisions get made." The builder brief is a reusable context document for AI, and this sentence is one of its inputs. The lesson's closing reflection returns to the sentence and asks what it revealed about where the builder's energy is going versus where it should be.